Attaching a memory store to a Claude Managed Agents session involves memory, yet the request goes to a session endpoint and follows the header rule for sessions. A memory store is the beta collection of text documents an agent keeps between sessions. When creating a session with a store attached, or calling any other session endpoint, the beta header to send is `managed-agents-2026-04-01`.